Before a team reorganization, an engineer at a bicycle maker tallies the work done in a Claude Enterprise project. She knows that a conversation in the project started further sessions for colleagues, yet neither her export nor the project's count reflects them.

Both results are expected for the new projects experience. On the Compliance API's `GET /v1/compliance/apps/sessions/remote`, the `project_ids[]` filter doesn't return sessions that one of the project's sessions starts for a user. Threads on a user's machine are the exception. The project's `chats_count` field leaves those started sessions out as well.

Comparing the filtered list with `chats_count` therefore can't reveal the gap, because both omit the same sessions. Her tally should be labeled as the sessions that the project filter returns, not as everything that the project set in motion.